# Questions and Answers About Extending Claude Code

**Do I need extensions to get work done?**
For most coding tasks, the built-in tools are enough. Claude Code ships a model that reasons about code together with tools for file operations, search, execution, and web access. Extensions are added to customize what Claude knows, to connect it to external services, and to automate workflows.

**Which features make up the extension layer?**
They are CLAUDE.md, output styles, skills, code intelligence, MCP, subagents, dynamic workflows, cross-session messaging, hooks, plugins, and marketplaces.

**How do they differ in when they act?**
They plug into different parts of the agentic loop. Some are always-on context that Claude sees each session, some are on-demand capabilities that you or Claude invoke, and some are background automation tied to specific events.

**Where should a newcomer begin?**
Begin with CLAUDE.md, the persistent context for project conventions, and let specific triggers prompt the rest. The rough order most teams follow runs from CLAUDE.md to an output style, then skills, an MCP server, a code intelligence plugin, a subagent, a hook, and finally a plugin.

**Do those triggers matter after the initial setup?**
Yes, because they also signal updates. Treat a repeated mistake or a recurring review comment as a CLAUDE.md edit rather than a single correction in chat. If you keep hand-tuning a workflow, revise the skill, the markdown file of instructions that holds it.

**Can I see or share results as something other than terminal text?**
Use an Artifact. It publishes output from the session as a private, interactive web page, such as an incident timeline that keeps updating while Claude investigates.